Whoever runs a Docker Compose deployment of MCP tunnels on Claude Platform (research preview) must monitor when the server certificate expires and renew it before that date. Once the new certificate is in place, the containers can stay running. That is true with programmatic access and with manual provisioning alike, because the tunnel proxy polls and automatically reloads the file configured as `tls.cert_file`.